**Q: Does Claude's code get a fresh container on every API response during programmatic tool calling?**

It did not in Anthropic's example. Programmatic tool calling (PTC) lets Claude call your tools from code running in the code execution environment, and the Claude Cookbook PTC tutorial of November 24, 2025 logged that environment's container ID and expiry after each response. In its run on `claude-sonnet-4-6`, two consecutive responses showed the same ID, `container_011CVSAwq5J4vNPi3A4P2Rwh`.

The expiry timestamp did change. After the first response, which held the `get_team_members` call, the container was set to expire at 05:41:17 UTC on 2025-11-24. After the second, which held eight `get_expenses` calls, the expiry had moved slightly later, to 05:41:19 UTC.